A network technician gets a ticket: a developer wants Claude to reach a server on the office network, and asks which firewall rules the host needs. The technician expects a request to open an inbound port.

An Anthropic MCP tunnel needs no inbound ports, because its connection is outbound-only. According to the preflight of the `/create-docker-mcp-tunnel` command in the mcp-tunnels plugin, the host running the tunnel needs outbound access to two destinations:

- `api.anthropic.com:443`
- the tunnel edge, at `198.41.192.0/19` and `2606:4700:a0::/44`, on port 7844

Port 7844 must be reachable over both TCP and UDP, so a rule covering only one of the two protocols falls short of the stated requirement. The technician allows that outbound traffic and opens nothing inbound.